**Getting Claude to read a Skill's files in full**

For Claude to read an Agent Skill's supporting files completely, none of them should be reachable only through another supporting file, since files found that way might be read in part. Files such as `advanced.md`, `reference.md` and `examples.md` each get their own link in the main `SKILL.md` file:

```markdown
**Advanced features**: See [advanced.md](advanced.md)
**API reference**: See [reference.md](reference.md)
**Examples**: See [examples.md](examples.md)
```

Authors who link this way are keeping references one level deep from `SKILL.md`.